**Checking a first run against a known result**

Yuki teaches an evening programming class and has just run a document search for the first time. Two passages came back with nearly identical scores, and she wants a worked example to show students how such output is read.

The RAG (Retrieval-Augmented Generation) example in the Claude Academy course "Claude with Amazon Bedrock" offers one. It searched a sample report using the course's custom `VectorIndex` store and this Python code:

```python
user_embedding = generate_embedding("What did the software engineering dept do last year?")
results = store.search(user_embedding, 2)
```

The software engineering section of the report had the lowest cosine distance, 0.71, which made it the most relevant match. The methodology section came second at 0.72. Cosine distance is lower for text that is more similar to the query, so 0.71 ranks ahead of 0.72.